**Q: I've been telling my team that everything Claude writes into Microsoft 365 is labeled as coming from an agent. Is that accurate?**

Only for email. Messages that Claude sends through the Microsoft 365 connector's write tools include an attribution header identifying them as agent-initiated. File writes, calendar writes, and Teams messages aren't currently tagged, so a channel post or an updated SharePoint file carries no such marker.

Calendar writes have a side effect to know about as well. When Claude creates or updates an event, Microsoft 365 automatically sends the attendees an invitation or update notice. Asking Claude to move a meeting, for instance, notifies the people invited to it.